Moving Claude Code between a Claude subscription, the Anthropic Console, and a cloud provider such as Amazon Bedrock leaves a core set of features available. That set includes hooks, skills, plugins, CLAUDE.md memory, checkpoints, sandboxing, Workflows, OpenTelemetry metrics, the managed settings file, both IDE extensions (JetBrains and VS Code), the Agent SDK, and the CLI. Also present on all providers, though with details that vary from one to another, are commands, subagents, and MCP servers.